Anthropic's article "Agents you can coach: how Asana builds human-agent teams with Claude" recommends identifying subject matter experts inside a business who can help build the agents a team uses, while everyone else gives feedback on tasks but cannot rewrite the agent. It advises that the team owning the standard an agent applies, such as brand voice or planning conventions, should own or administer that agent. It also suggests building memory during work by asking the agent to remember decisions worth keeping or delete ones no longer relevant or true.